The Celayix plugin for Claude, which queries Celayix workforce management data, requires the user to authenticate once. The credential is a Celayix MCP token, generated via the Celayix Token API. After that single step, sessions are generated automatically, so the user does not need to log in for each of the plugin's tools.